**Enterprise Admin Console: added Claude products**

The Enterprise Admin Console is a place from which admins manage Claude Desktop, and it now covers more of Anthropic's products. Admins who already manage Claude Desktop from the console can also manage Claude Code there, along with Claude for Excel, PowerPoint, Word, and Outlook. Anthropic's Claude changelog lists this capability as a beta.